**Could someone with `Get*` and `List*` on Claude Platform on AWS pull our key material or the header values we set for telemetry export?**

No. Those wildcards, found in `AnthropicReadOnlyAccess`, `AnthropicInferenceAccess` and `AnthropicLimitedAccess`, show the records while the secret values stay hidden:

| Resource | Readable | Never readable through the wildcards |
| --- | --- | --- |
| Encryption keys | Registered key ARNs and metadata | Key material |
| Telemetry destinations | The organization's destinations | Header values |
| Vaults | Each vault | Credential secrets |
| Webhooks | Each webhook | Signing secrets |

This protection doesn't extend to ordinary content. The same wildcards do read file contents, batch results and memory store contents in every workspace.